Midway through an invoicing task, the model in Fatima's accounting assistant asks to open a template in the workflow's folder that was not on the file list when the workflow loaded. The server would return it, and her code currently allows any path under that folder.

Under SEP-2640, the MCP Skills Extension proposal (created 2026-04-23, status Final), her assistant is a host and should refuse. A skill's `resources` array is complete: it names every file of the skill. An unlisted file is therefore a change to the skill. While acting on a skill, which lasts at least as long as its `SKILL.md` is in the model's context, a host MUST resolve reads of the skill's files only to URIs listed in that entry's `resources`. A read of an unlisted file within the skill MUST be treated as a verification failure equivalent to a digest mismatch.